**I keep adding "don't over-explain" and "never pad the answer" lines to my prompt for Claude Opus 4.8. Is a longer list of prohibitions the best approach?**

Probably not. Targeting the specific kind of verbosity you see is the right idea: if Claude Opus 4.8 over-explains, additional prompt instructions can prevent it. The form of those instructions matters, though. Positive examples that show Claude communicating at the level of concision you want tend to be more effective than negative examples or instructions about what not to do. Try replacing some of your prohibitions with a sample question and a model answer written at exactly the length and depth you are after.